**Test plan for a Python async tool loop on the Claude Messages API**

*System under test:* Anthropic's tutorial program for async tools, in which slow calls run in the background. It uses `claude-opus-5-6`, the `wait` tool and a stand-in `run_tests` that sleeps for 10 seconds. On exit, a cleanup step ends unfinished calls.

**Case 1: ordinary run.** Expect printed `text` blocks and, after a pause, a report of the failed test. In a typical run `claude-opus-5-6` calls `run_tests` and then either calls `wait` or ends its turn, sometimes announcing first that the tests are running. Accept both paths, and avoid matching exact wording, which changes between runs.

**Case 2: error while the tests run.** Raise an exception during a wait, then inspect `messages`. A call that was still running should have this result, with its own ID:

```python
{
    "type": "tool_result",
    "tool_use_id": tool_use_id,
    "content": "api: This tool call was stopped before it finished. Its outcome is unknown.",
    "status": "failed",
}
```

**Case 3: work finishes as the loop fails.** The cleanup begins by collecting, with a wait of 0 seconds, the final results that were never sent. Expect the real outcome in `messages` for such a call.

**Case 4: traffic during cleanup.** Count the API requests, and expect none, since the step only edits `messages`. The tutorial program then discards that list. If the application resumes conversations, also confirm that it saves `messages` right after the calls are ended, failed runs included.

**When a run goes wrong:**

| Observation | Action |
| --- | --- |
| `Claude stopped early: max_tokens` | Increase `max_tokens` in the loop and rerun. |
| Exit with a 400 error | Look up the message among the async tool errors. |